**`plugin.name` on the Claude Code cost counter**

`plugin.name` is an attribute of Claude Code's OpenTelemetry metric `claude_code.cost.usage`. It names the plugin that provides the active skill or subagent, or the plugin whose `$.model` call made the request, and is absent for other requests. Official-marketplace plugin names appear verbatim, while third-party names can become `"third-party"`. From v2.1.348, third-party plugin and skill names can appear verbatim in `plugin.name` and `skill.name` when `OTEL_LOG_TOOL_DETAILS` is unset. This setting hides them:

```bash
export OTEL_LOG_TOOL_DETAILS=0
```